**How to check a verified proof for presentation anti-patterns**

This procedure follows `presentation_prompts.md`, the presentation-pass reference of the math-olympiad skill in Anthropic's claude-plugins-official GitHub repository. It applies after verification, when the proof is known to be correct and a fresh agent is polishing the write-up.

1. **Keep the full list in view.** The agent should flag and fix seven things: discovery-order exposition, overkill constructions, proof by intimidation, unnecessary generality, orphan lemmas, unlabeled case splits and missing signposts. The steps below cover three of them.

2. **Compare each bound with its use.** Read the bound, then read the line that follows. If what was proved is parametrically stronger than what that next line consumes, the file calls this the tell of an overkill construction. Weaken the bound until it is tight.

3. **Search for claims of obviousness.** Look for "Obviously…", "It is trivial to see that…" and "A standard argument shows…". These are proof by intimidation. A step that is truly trivial fits in a single sentence, and the agent's task is to supply it.

4. **Inspect every division into cases.** The file's picture of an unlabeled case split is a proof with five cases and no indication of why there are five or what sets them apart. Give each case a name, and tell the reader upfront which one carries the content.

The presentation prompt states the target for the finished LaTeX: a strong grad student could reconstruct every suppressed detail, and a professor could skim the step names alone and nod.